While preparing a class on consumer contracts, a business law instructor looked for a real agreement in which protective clauses benefit companies other than the one the customer signs up with. She uses Claude for lesson planning and wondered whether Anthropic's agreement offered an example.

It does. In the Consumer Terms of Service update that took effect on April 15, 2024, Anthropic clarified that its "Providers" are intended third-party beneficiaries of specified disclaimers and limitations of liability. "Providers" is a defined term, and the same update revised it to include Anthropic's affiliates, licensors, distributors, and service providers. The word "specified" matters for her lesson: the status was tied to particular disclaimers and limitations of liability. The Claude Help Center article "Terms of Service Updates" reported this only in summary and did not name the clauses, so she should read the full terms to identify them.